"if I mark this down 15%, do I have enough stock to cover the demand?" is a pricing question and an inventory question at once. A correct merchant agent stages the markdown and attaches a stock projection, while wrong answers handle one part and skip the other. Tests written for pricing alone or inventory alone would not notice, since each looks only at its own half. Ali Shazal and Matthew Koen use the example in Anthropic's September 2026 "A guide to the anatomy of effective commerce agents" to argue for multi-capability cases that grade both parts.